Giving an already created Claude Managed Agents (beta) session a file or a GitHub repository means attaching a `file` or `github_repository` resource, which is possible as long as the environment isn't self-hosted. Many SDK resources use `create`, as in `sessions.create`, but session resources break that pattern. Python and TypeScript code calls `client.beta.sessions.resources.add`, which sends `POST /v1/sessions/{session_id}/resources`, the operation named AddResource.